**Customer-managed encryption keys on the two cloud-hosted Claude platforms**

A customer-managed encryption key (CMEK), called an external key in Anthropic's Admin API, is registered and then attached to a workspace. How much of that sequence can be scripted depends on the cloud platform.

*Claude Platform on AWS.* The CMEK external-key endpoints belong to the short list of Admin API endpoints that function on this platform. The others are workspaces, telemetry destinations, and the beta usage and cost analytics endpoints. A setup script can therefore handle both the workspace and the key by API. It cannot go on to add people or manage API keys, because members, workspace members, invites, API keys, rate-limit reports and the legacy usage and cost reports are unavailable.

Such a script sends its requests through Amazon's gateway and signs them with the user's AWS credentials. An Admin API key (`sk-ant-admin...`) or an OAuth token does not work there.

One step that a script author might look for is missing: this platform has no endpoint for validating an external key. Validation happens at the moment the key is attached to a workspace, so the attach step is also the check. Registering and attaching can be done in the Claude Console as well.

*Claude Models on Google Cloud (Anthropic managed).* Most Admin API endpoints are not offered on this platform, and Admin API keys don't work. An administrator registers, verifies and attaches CMEK keys in the Claude Console, which is also where workspaces are managed.

| Step | Claude Platform on AWS | Claude Models on Google Cloud (Anthropic managed) |
| --- | --- | --- |
| Register key | API or Console | Console |
| Check key | Validated on attach | Verified in Console |
| Attach key | API or Console | Console |